After a merger, a dental-supplies wholesaler has two Claude accounts, and a developer can't tell which keys in an ordering agent's sandbox count as "ours".

Claude Managed Agents (beta) settles this by ID. For the restrictions on Claude API calls from `limited` cloud sandboxes, the reference point is the session's organization, meaning the one that runs the session. Its **Organization ID** appears in Organization settings in the Claude Console. The developer compares that value with the ID of each key's owner. A mismatch makes the key another organization's key, unless the owner is on the session organization's list of trusted organizations. Trust doesn't extend to Claude Code routine tokens: one from a trusted organization is still treated as another organization's key. Sandbox calls that use another organization's key go on the list of calls to move.